A computational biologist passes annotated data through a merging pipeline one day and unannotated data the next, and his results turn up under different names. The cause is a branch in `integrate_datasets`, a function in the scvi-tools skill of Anthropic's bio-research plugin. If `labels_key` is given and that column is present in `adata.obs`, the function trains scVI (the unsupervised model) for up to 200 epochs. It then initializes scANVI (the model that uses cell type labels) from it, trains that for up to 50 epochs, and stores the embedding as `X_scANVI`.

```python
model = scvi.model.SCANVI.from_scvi_model(
    scvi_model,
    labels_key=labels_key,
    unlabeled_category="Unknown"
)
model.train(max_epochs=50)
rep_key = "X_scANVI"
```

Otherwise only scVI is trained, for up to 200 epochs, and the embedding is `X_scVI`. A `labels_key` that matches no column in `adata.obs` also takes this second path.